Application Default Credentials (ADC) let the TypeScript `AnthropicGoogleCloud` client from `@anthropic-ai/google-cloud-sdk` authenticate to Claude Models on Google Cloud (Anthropic managed) without any auth options. After ADC is set up, for example with the command below, the client fetches a Google bearer token and refreshes it on its own.

```bash
gcloud auth application-default login
```

```ts
const client = new AnthropicGoogleCloud({
  project: 'my-gcp-project',
  workspaceId: 'wrkspc_...',
});
```